**Listing federation issuers in Terraform**

To read a list of federation issuers into a Terraform configuration, a user of Anthropic's provider declares a data source and then reads its `items` attribute. That attribute is an Attributes List and is read-only, so it reports what was fetched and is not set in configuration. The data source that does this is named `anthropic_federation_issuers`, and it belongs to the `anthropics/anthropic` provider, which is a public beta release.